**I thought Claude couldn't make slides until you set up a design system. Do I have to build one first?**

No, setup isn't required. Claude can produce a good deck or screen straight from a prompt. The catch is how it looks: Claude hasn't seen your brand, so it falls back on its own defaults, and the result won't look like it came from your company. A design system, which is your company's design decisions recorded in a reusable form, closes that gap by giving Claude your colors and type, plus your team's real components if you include them. The feature is in beta on Pro, Max, Ultra, Team and Enterprise plans and isn't offered on Free.